A game studio's internal build-status server has started requiring a token. The developer's worker was adapted from example code that connects with no authentication, and it now gets turned away.

The server speaks the Model Context Protocol (MCP) and is wrapped as custom tools, which your own code runs, in a Claude Managed Agents (beta) self-hosted sandbox. Since your code is the MCP client, credentials are set on what you hand to the MCP transport. The setting's name depends on the language:

| Language | Configure |
| --- | --- |
| Python | `http_client` |
| TypeScript | `requestInit` |
| Go | `HTTPClient` |
| C# | `AdditionalHeaders` |
| Java | `.customizeRequest()` |
| PHP, Ruby | `headers` |
| Rust | `.custom_headers()` |

A studio writing in TypeScript would put the token in `requestInit`, while a Python team would configure the `http_client` it passes in.